Priya, an IT administrator at a logistics company, has been keeping a spreadsheet of the connectors that staff are not allowed to ask for, and she suspects it is out of date. She wants to check one connector against the live setting.

The Claude API's Get Connector Request Block endpoint answers that question. A Connector Request Block stops an organization's members from asking for one directory connector, and this call retrieves the block for a single connector:

```
GET /v1/organizations/connector_request_blocks/{directory_connector_id}
```

Priya puts the connector's directory listing ID, prefixed `mcpd_`, in the path and sends the header `anthropic-beta: ce-connectors-2026-09-16`. The endpoint is part of the Connectors API, which is in beta for Claude Enterprise organizations only. Claude Platform (Claude Console) organizations and organizations with HIPAA readiness enabled cannot use it.